The **Compliance** page in the Claude Console can, for an organization on the Claude API, show a page-not-found error or appear without its **Compliance API** section. Two checks come first: confirm that you hold the admin role, and confirm that the organization has no parent organization. When both are true, the organization might not be eligible for self-service enablement. Contact your account team or Anthropic support at `support.claude.com`.